**Q: I've been keying my Claude Managed Agents dashboard by agent, assuming one agent means one thread. Now three rows collide. What did I get wrong?**

The one-to-one assumption doesn't hold. In a Claude Managed Agents (beta) multiagent session, every working agent has a session thread of its own, but the primary thread's agent is able to call multiple copies of a single subagent. Each copy gets a separate thread, and all of those threads are associated with the same `agent`. Three copies of one subagent produce three threads, which would explain your collision. Key the rows by thread ID instead.

Expect threads from one more place as well: a workflow run also creates session threads, so subagent calls aren't the only origin.